**Kinds of Claude skills you can build**

Claude skills can capture how an organization works, enable specialized expertise the user doesn't personally have, or work together to handle complex workflows. Examples include skills for CRM automation, legal contract review, sprint planning, SEO content, music composition, and report automation. A skill reviewer skill evaluates another skill's effectiveness, suggests improvements to its instructions, identifies missing edge cases, and recommends structure changes.